Maya works on a freight-tracking dashboard. Her team runs a stand-in server during testing, and she wants her terminal requests to Claude to go to that address. She has been considering rewriting each command as a hand-built HTTP call.

That rewrite isn't needed, because the `ant` CLI, Anthropic's command-line tool for the Claude API, can target a different API host. It offers two ways: the `ANTHROPIC_BASE_URL` environment variable and the `--base-url` flag.

```bash
export ANTHROPIC_BASE_URL=https://test-host.example.com
ant models list

ant models list --base-url https://test-host.example.com
```

The address shown is a placeholder for her own host. One exception matters if she uses profiles, the CLI's named sign-ins. In the latest version of `ant`, requests made with `--profile` ignore `ANTHROPIC_BASE_URL` unless a key or token is piped in, while `--base-url` still applies.